The `/new-sdk-app` command in the Agent SDK Development Plugin (anthropics/claude-plugins-official) tells Claude not to consider the task of creating a Claude Agent SDK application complete until the code passes verification. What verification means depends on the language. In a TypeScript project, Claude is to run the type check below and fix all type errors before finishing:

```bash
npx tsc --noEmit
```

In a Python project, Claude is to verify that syntax and imports are correct.